Two siblings who run a sailing school want Claude for Desktop to look up forecasts for them. Lena has a MacBook, Jonas has a Windows laptop, and both want an identical starting folder for their Go project.

They are building the Model Context Protocol (MCP) weather server in Go, which needs Go 1.25 or higher. On macOS or Linux, Lena runs:

```bash
mkdir weather
cd weather
go mod init weather
go get github.com/modelcontextprotocol/go-sdk/mcp
touch main.go
```

In Windows PowerShell, Jonas changes only the first and last commands:

```powershell
md weather
cd weather
go mod init weather
go get github.com/modelcontextprotocol/go-sdk/mcp
new-item main.go
```

Either sequence creates the directory, initializes a Go module named `weather`, installs the MCP Go SDK as a dependency, and creates `main.go`, the file that will hold the server code.